On Claude Opus 5.5, input tokens cost $4 per million and output tokens cost $20 per million, in USD. Thinking is billed at the output rate, as this sample Claude API request shows:

| Part | Tokens | Billed as | Cost in USD |
| --- | --- | --- | --- |
| Prompt | 2,000 | Input | $0.008 |
| Thinking | 3,000 | Output | $0.06 |
| Answer | 500 | Output | $0.01 |

The thinking row is the biggest of the three. When the conversation continues, the 3,000 thinking tokens return as input together with the prompt and the answer.